`data-consolidate`, the skill in Anthropic's Claude for Manufacturing plugin that joins plant data into one dataset, matches records on six keys: part number, production work order, sales order, lot, asset and supplier. Its workflow names a shorter list of five anchors that the join is built around, which are part, production work order, sales order, lot and asset. Supplier appears among the keys but is not one of the five anchors.